How many times has a long Claude agent session had its history condensed? In Managed Agents, where compaction (beta) runs without any opt-in to keep the conversation history inside the context window, every single compaction is announced by an event. Counting those events gives the answer, and the one to look for is named `agent.thread_context_compacted`.